**Intended users of the scVI-Tools skill bundle**

The scVI-Tools skill bundle, a bioinformatics skill for Claude, is designed for scientists who analyze single-cell data. That audience includes people working with spatial, epigenetic and scRNA data. Its purpose is to let them use the deep learning methods from scvi-tools without needing to read through extensive documentation first. It can be added to Claude Code or to Claude.ai.